The QuickDesign skill adjusts its banana-edit approval step to the kind of session. A banana edit is a Nano Banana image edit that will serve as a reference for Seedance video generation. When the edit looks good and the user is paying attention in an active session, one short turn for approval is fine. When the session is autonomous or wakeup-driven, Claude leaves the Seedance launch for the next turn, after an explicit user signal. The skill is in anthropics/claude-plugins-community.